One incident, two audiences: Sofia, a technical account manager, must email a client's vice president and also answer that client's developer in chat. She worries about burying the executive in detail and giving the developer too little.

Among the quality checks in the /draft-response skill of Anthropic's customer-support plugin (anthropics/knowledge-work-plugins), two cover this problem. Before presenting a draft, Claude is told to verify that it is appropriate for the stakeholder level, which the skill spells out as "not too technical for executives, not too vague for engineers". Claude also verifies that the length is appropriate for the channel: shorter for chat and fuller for email. Under these checks, Sofia's email to the vice president would be fuller but light on technical detail, while the chat message to the developer would be short without being vague.